**The Merge queues permission of the Claude GitHub App**

**Merge queues** is a permission of the Claude GitHub App that Claude Approvals needs when your repository uses a GitHub merge queue. An owner of your GitHub organization has to accept it, so ask one to do so. Until the permission is accepted, the commits that the queue creates get no check. Wherever GitHub requires the **Claude Approvals** check, queue entries then wait.